**We have notes on how an old internal system works. I want Claude Code to use them when relevant, but nobody should need to run them as a command. Which setting fits?**

Make the notes a skill and put this in its frontmatter, the YAML block at the top of `SKILL.md`:

```yaml
user-invocable: false
```

In Claude Code, that setting means only Claude can invoke the skill; users can't. It's intended for background knowledge that isn't actionable as a command. A skill named `legacy-system-context` that explains an old system is a good example: Claude should have that knowledge when the conversation touches the system, but typing `/legacy-system-context` isn't a meaningful action for a person. The skill's description stays in context, and the full content loads when Claude invokes it.